Priya likes to keep two branches checked out side by side. In a Claude Desktop Code session she asked Claude to set up a second working directory for a hotfix branch, and the Git command failed. A commit that Claude tried in a neighbouring checkout failed as well.

Both failures match a change in Claude Desktop v5.11492.5 (2026-11-13). Git calls such an extra checkout a worktree, and that release changed sandboxed shell commands in Code sessions so that these commands fail:

```
git worktree add
git worktree move
git worktree remove
```

A sandboxed commit also fails in a worktree that the session was not started in or given. For the hotfix commit, Priya should use a worktree that the session was started in or was given.